**If I list folders in `allowedWorkspaceFolders`, is a WSL session fully fenced in to those folders?**

No. In Claude Desktop on 3P (third-party deployments), `allowedWorkspaceFolders` lists the folders Claude can use, but it only partly limits Code's shell commands. A Code session inside WSL under this key needs bubblewrap and socat installed in the distro, and its shell commands can still read the Windows drives under `/mnt`. Setting `blockReadsOutsideWorkingDirectories` hides those drives apart from listed `/mnt` folders, though users can re-open them.

Other settings can also undo the protection. Claude Code's server-managed settings, among others, can remove both the session's sandbox and `blockReadsOutsideWorkingDirectories`. WSL sessions on a managed device additionally need a machine-wide `disableWslSessions` of `false`.